Appending `?event={event_id}` to a session URL turns it into a direct link to one event of a Claude Managed Agents (beta) session. Replace `{event_id}` with the event's ID, and the Claude Console session viewer opens the session at that event. The viewer, which only Developers and Admins can access, has a second route as well: selecting a mark on its timeline minimap, the zoomable activity overview, jumps to the event behind that mark.